A developer running a code-migration product set a spending cap on a session. Midway through a large repository all progress stopped, and spending had gone past the cap. The work was a workflow run in Claude Managed Agents (beta), a program that the agent wrote to run many agents in their own threads.

Both symptoms are how the session budget behaves. When a session reaches its budget, every open run pauses, and the session reports `idle` with `budget_reached`. If a tool call is also waiting, it reports `requires_action` instead, so a client should not watch only for `budget_reached`. The overshoot occurs because each thread completes the model request it had already started. A run can pass the budget by one request for each working thread, which the developer should allow for when choosing the cap.